Sometimes the thing a server should contribute is wording prepared ahead of time: a template or a set of instructions that steers how an interaction with a language model proceeds. The Model Context Protocol (MCP) has a server primitive, one of its fundamental building blocks, for this purpose. In the 2026-07-28 MCP specification, these pre-defined templates and instructions are called Prompts.